Organization settings > Library > Policy is where an owner of a Claude Team or Enterprise organization enables plugins. The owner first turns on Cloud code execution and file creation if it is off, since plugins require it. Next, the owner turns on Skills, which is renamed Plugins on November 30, 2026. For an organization using the HIPAA configuration, the BAA still doesn't cover plugins, skills, or connectors after they are switched on, so protected health information (PHI) must stay out of them.